The size limit on a Claude Tag Bundle's `instructions` is 10,000 bytes of UTF-8. It's counted in bytes, not characters, so a character count can't show whether the text fits. Update Bundle, the request that changes a Bundle's instructions, returns `400` when the text is longer than the limit. The limit is part of the Claude Tag API, a beta that only Claude Enterprise organizations can use.